**We run Claude on Google Cloud, and I noticed there's one flavor managed by Anthropic and another managed by Google. I'd like our agent to keep notes from one session to the next. Does it matter which one we're on?**

For the availability of the memory tool, it makes no difference. Claude Models on Google Cloud (Anthropic managed) and Claude Models on Google Cloud (Google managed) both support it through the Messages API, with all models, and it is stable on both.

The memory tool is the feature that fits your goal: Claude writes what it learns to files under `/memories` and reads them back in later conversations. Your application executes those file operations on storage that you control.